**Claude Code stops with `Illegal instruction` on an old CPU or in a virtual machine**

On x64 Linux, an aging processor may lack instructions that the Claude Code native binary depends on, and a virtual machine may conceal them from its guest. Either situation can produce `Illegal instruction`. To check, run `grep -m1 -ow sse4_2 /proc/cpuinfo` and see whether anything comes back. If the command prints nothing, the system is missing the instruction set that Claude Code requires on this platform, SSE4.2. Installing by another method delivers the same native binary and leaves the error in place.